**Q: I've picked an outline for my memo with Claude. Is it time to ask for the paragraphs?**

Not yet. In the writing exercise of Claude Academy's AI Fluency for Scientists course (beta), the step after choosing an outline is the thesis statement, which is the one point the memo has to make. In the same chat, send:

```
Propose a thesis statement for the memo, in one or two sentences. Don't draft anything else yet.
```

Then respond to what Claude proposes. Tell it which parts you agree with and which you disagree with, and keep going until the thesis says what you mean. Work on individual paragraphs comes after that.